**Protecting client secrets in MCP's OAuth Client Credentials extension**

Client secrets, the long-lived credentials supported by the OAuth Client Credentials extension for the Model Context Protocol (MCP), call for four precautions:

- Store them in a secrets manager, never in source code or in environment files checked into version control.
- Rotate them on a regular schedule and immediately after any suspected compromise.
- Scope the credentials to the minimum permissions required.
- Prefer JWT assertions, which are tokens signed with the client's private key, when possible.